**Replaced refresh tokens after 30 seconds**

A replaced refresh token in Linked billing (Claude Platform OAuth, beta) is one that you already exchanged at `auth.claude.com` for a customer's new tokens. Sending it again once 30 seconds have passed since the replacement gets `invalid_grant` and ends the connection, which is the record tying the customer's Claude organization to one of your user profiles. Every token is revoked, the customer shows as **Unlinked**, and nothing can bill them until they link again.